Priya is writing an internal dashboard for a media company on Claude Enterprise. She already has a record of a connector that employees asked for, and now she wants the names behind it. She tried putting the connector's display name in the URL and is unsure what belongs there.

The List Connector Request Requesters endpoint, in the beta Connectors API, expects an ID:

```
GET /v1/organizations/connector_requests/{directory_connector_id}/requesters
```

The `directory_connector_id` path parameter is the ID of the connector's listing in the connector directory, and it begins with `mcpd_`. Priya does not need a separate lookup, because the same value appears as `directory_connector.id` on Connector Requests and on Connector Request Blocks. She copies it from the record she holds into the path and includes the required header `anthropic-beta: ce-connectors-2026-09-16`. This API is unavailable to Claude Platform (Claude Console) organizations and to organizations with HIPAA readiness enabled.